Responses given in an Anthropic survey, study, or interview may reach readers outside the company, along with the findings drawn from the research. Anthropic may release both in an aggregated, de-identified, or anonymized form, through publication or other means. AI safety research and research on how people use the Services are among the work covered. This permission appears in the Supplemental Anthropic Interviewer Privacy Policy.